A distributor of plumbing parts carries about 40,000 SKUs and sells through several marketplaces and retail partners. Its ecommerce lead, Tomás, is comparing catalog tools for Claude and wants to know whether his company is the kind of business a given plugin was made for.

Merchkit's listing in the Claude marketplace states its audience directly. The plugin is for ecommerce teams at brands, distributors or retailers that manage between 500 and 5M SKUs across marketplaces, retail partners and AI shopping surfaces. Tomás's company matches on each point: it is a distributor, its 40,000 SKUs fall inside the range of 500 to 5 million, and it sells through marketplaces and retail partners. A shop with a few dozen products would sit below the range that Merchkit names as its intended users.